**Code review: a Go handler for Claude code execution output**

A pull request reads results from a Claude API response with the Anthropic Go SDK. The submitted loop:

```go
for _, block := range response.Content {
    switch b := block.AsAny().(type) {
    case anthropic.CodeExecutionToolResultBlock:
        fmt.Println("stdout:", b.Content.Stdout)
    }
}
```

**Comment 1: the structure is right, but cases are missing.** Type-switching on `block.AsAny()` over `response.Content` is the correct approach. The switch also needs `anthropic.BashCodeExecutionToolResultBlock`, the block that `CodeExecutionTool20260521Param` returns, and `anthropic.ServerToolUseBlock`. The latter logs what Claude invoked:

```go
case anthropic.ServerToolUseBlock:
    fmt.Println("tool:", b.Name, "input:", b.JSON.Input.Raw())
```

`b.Name` is the server tool's name, and `Raw()` returns the input JSON as a string.

**Comment 2: `Stdout` is read without checking the type.** `b.Content` is a union. Stdout is readable for `"code_execution_result"`, which also has `ReturnCode`. An `"encrypted_code_execution_result"` offers no readable stdout, though `ReturnCode` and `Stderr` remain available. Treat anything else as an error and print `ErrorCode`.

**Comment 3: generated files are dropped.** Their ids sit in `b.Content.Content`. Declare `var fileIDs []string` before the loop and revise the case:

```go
case anthropic.CodeExecutionToolResultBlock:
    switch b.Content.Type {
    case "code_execution_result":
        fmt.Println("stdout:", b.Content.Stdout, "exit:", b.Content.ReturnCode)
    case "encrypted_code_execution_result":
        fmt.Println("exit:", b.Content.ReturnCode, "stderr:", b.Content.Stderr)
    default:
        fmt.Println("error:", b.Content.ErrorCode)
    }
    for _, output := range b.Content.Content {
        fileIDs = append(fileIDs, output.FileID)
    }
```

The bash case should collect `output.FileID` the same way, once its type is confirmed as `"bash_code_execution_result"`.